The beta header `output-300k-2026-03-24` works on the Message Batches API, where it allows up to 300k output tokens. Support is model-specific and covers nine Claude models:

- Opus: Claude Opus 5.5, Claude Opus 5, Claude Opus 4.8, Claude Opus 4.7 and Claude Opus 4.6
- Sonnet: Claude Sonnet 5.5, Claude Sonnet 5 and Claude Sonnet 4.6
- Haiku: Claude Haiku 5.5

It concerns batch requests only; the max output figure for the synchronous Messages API is a separate limit.